# Design note: signing key rotation for a self-operated issuer

This note covers teams that run their own token issuer and connect it to the Claude API through Workload Identity Federation, where Anthropic verifies the issuer's JWT before minting an access token. Verification uses the issuer's JWKS, its published set of public keys, so rotation has to fit the way Anthropic obtains that set.

**Fetched modes.** With `jwks.type` set to `discovery` or `explicit_url`, Anthropic fetches the JWKS and caches it. A token signed with a newly published key might be rejected with a signature error for up to 1 minute, until the cache refreshes.

**Rotation policy.** Two rules avoid those failures:

- Put the new key in the JWKS at least 15 minutes before the issuer signs anything with it.
- Leave the replaced key in the JWKS until every token that it signed has expired.

Managed identity providers typically follow this pattern without intervention. Operators of a self-managed Kubernetes cluster, a SPIRE OIDC discovery provider, or an Okta custom authorization server with a configured rotation schedule should confirm that their policy publishes keys ahead of first use.

**Inline mode.** Under `inline`, the keys live in the issuer configuration and nothing refreshes them automatically. Each rotation requires you to update that configuration with the new JWKS. Otherwise every token exchange fails signature verification.

**Checks after a failure.** For `discovery`, fetch `<jwks.discovery_base or issuer_url>/.well-known/openid-configuration` over public HTTPS on port 443 and confirm that `jwks_uri` resolves. For `explicit_url`, request the JWKS URL itself. For `inline`, verify that the signing key has not changed since the keys were registered.